To check that a deployed Worker picks up work and starts a container, create a session and watch the logs. In the claude-quickstarts Cloudflare Containers demo, the log shows `[webhook] polled work=...` followed by the container's own JSON log. The agent and environment IDs come from `claude-lock.json` through `jq`, looked up by declaring file:

```sh
jq -r '.resources["./agents/webhook-demo.md"].id' ../webhook-demo/claude-lock.json
```

Those IDs go to `ant beta:sessions create` as `--agent` and `--environment-id`, with a `user.message` in `--initial-event`. The logs are streamed by `npx wrangler tail`.